**Zoom cloud recording endpoints in the Zoom plugin for Claude**

Anthropic's knowledge-work-plugins repository on GitHub contains a Zoom plugin in the folder `partner-built/zoom-plugin`. It is a Claude plugin for planning, building and debugging Zoom integrations. One of its skills, `rest-api`, carries a reference file on recordings (`skills/rest-api/references/recordings.md`), which covers the Zoom REST API endpoints for accessing and managing Zoom cloud recordings.

The reference lists four such endpoints. Two of them retrieve recordings and two remove them.

Retrieval can start from either a user or a meeting. The user-level call lists the cloud recordings of one user:

```bash
GET /users/{userId}/recordings
```

It accepts two query parameters, `from` for the start date and `to` for the end date, and both are written as YYYY-MM-DD. When the meeting is already known, the meeting-level call gets the recordings of that specific meeting:

```bash
GET /meetings/{meetingId}/recordings
```

Deletion is addressed by meeting, at two levels of detail. The first form deletes a meeting's recordings, and it uses the same path as the meeting-level retrieval call with the `DELETE` method in place of `GET`. The second form adds a `recordingId` segment to the path and deletes a single recording file.

```bash
DELETE /meetings/{meetingId}/recordings
DELETE /meetings/{meetingId}/recordings/{recordingId}
```

In these paths, the names in braces are placeholders that the caller replaces: `userId` for the user, `meetingId` for the meeting and `recordingId` for the individual file.